Claude for Financial Services handles several kinds of Excel work. It builds financial models, including DCF (discounted cash flow), LBO (leveraged buyout) and comparables analyses. It generates formulas and structures spreadsheets with proper formatting. Given an existing workbook, it can analyze the model, extract insights from complex files and help identify formula errors. It can also create simple, well-structured models that validate the assumptions made in more complex ones. One limitation applies: Excel models may require manual review and adjustment for complex formulas.